**Revoke** is the Claude Console action that stops a compromised or retired app authenticating by App Attest through the beta Claude for Foundation Models Swift package. On the App integrations page (`platform.claude.com/keys/app-integrations`), find the app's integration, open the **More actions** menu (three dots) at the end of its row, select **Revoke**, and confirm. Outstanding tokens are revoked, and devices can't request more. The action is permanent and applies to every bundle ID in the integration. Restoring access means creating a new app integration and updating the app with its client ID.